Hyperlink Requirements, marked with three stars in the earnings-analysis skill's report template (earnings-reviewer agent plugin, Anthropic's financial-services repository), state that all URLs in the Word report must be clickable hyperlinks. A link is blue, underlined text that opens on Ctrl+Click, and its display text is meaningful rather than the raw URL. Plain text URLs are not allowed, and every source citation should have a clickable link where applicable.